**Q: On the command line I use Claude Code's `--settings` and `--add-dir` flags. What are the equivalents in the Python SDK's options?**

The matching options are `settings` and `add_dirs`. The Python Claude Code SDK added `ClaudeCodeOptions.settings` for the `--settings` flag in version 0.0.18, then `ClaudeCodeOptions.add_dirs` for the `--add-dir` flag in version 0.0.19. Note the spelling: the flag is singular, `--add-dir`, while the option is plural, `add_dirs`.

The class name has since changed. Version 0.1.0 renamed the SDK to the Claude Agent SDK and renamed `ClaudeCodeOptions` to `ClaudeAgentOptions`, so on 0.1.0 or later you set these options on `ClaudeAgentOptions`.